`hard_disqualifier_stopped: true` on a claude-for-manufacturing intake form means the plant cannot build the job as specified. The intake form contract classes this as a case that degrades rather than blocks: the `quote-build` skill quotes only on an explicit override, and it carries the disqualifying constraint onto the exclusions list. In the contract's worked example the flag is off:

```yaml
hard_disqualifier_stopped: false
```